After adding a claude.ai Project to her Claude Code settings for usage reporting, Yuki wants proof that it took effect. She runs a quick `claude -p` command, sees no mention of the Project, and assumes she made a mistake.

The missing message tells her nothing, because the confirmation for `attributionProject` never appears in `claude -p` or SDK runs. It shows up when the next interactive session starts, as a line that names the Project and the file the value came from:

```text
This session names claude.ai Project 4b1d7e2a-9c3f-4e8a-b6d1-2f5a7c9e0b13 for usage reports (~/.claude/settings.json)
```

When the line contains a UUID, she should compare it with the address of a Project she can open and confirm that they match. The key requires Claude Code v2.1.305 or later, and reporting usage by Project requires a Claude Enterprise plan with eligibility for Project tags.